# How to fix SSH server and shell errors for Claude Desktop remote sessions

After SSH connects, Claude Desktop places and starts its programs on the host. The host's SSH server or the user's shell can get in the way. In these steps, "device" is the computer running Claude Desktop, and the bracketed codes appear under **View details** on the error card.

## 1. Make SFTP available

For `[SFTP_UNAVAILABLE]`, enable `Subsystem sftp` in the host's `sshd_config`.

For `[SFTP_NOT_STARTED]`, shown as `SFTP doesn't start on <host>`, open a terminal on the device and run `sftp` against the same host to see what stops it. Then inspect the settings and files named in the message.

## 2. Allow enough sessions per connection

`[SESSION_LIMIT]` comes with the text `<host> allows too few SSH sessions per connection`. Raise the limit in the host's `sshd_config`, for example to OpenSSH's default of 10:

```text
MaxSessions 10
```

Reload the SSH server afterward. Where the host has to keep its lower limit, have Claude Desktop use the device's OpenSSH client.

## 3. Let commands receive input

`[EXEC_NO_INPUT]` reads `Commands on <host> get no input`. Test the host from the device, substituting your own user and host:

```bash
echo hi | ssh user@build01.corp.example.com cat
```

Output of `hi` means that commands get input. To clear the error, have the user look at their shell startup files on the host, such as `~/.bashrc` or `~/.zshenv`, and stop them from asking questions in non-interactive shells. If no startup file asks anything, the host's administrator needs to let SSH commands receive input.